**Worked example: a breakout exercise in Zoom Client View**

Suppose a web app embeds a workshop with the Zoom Meeting SDK Web Client View, the full-page Zoom interface scripted through `ZoomMtg`. The facilitator wants to split attendees into two breakout rooms and bring them back for questions. The calls below follow the Zoom plugin's Client View skill.

The app first registers a listener for `onRoomStatusChange`, which reports breakout status as a number: 2 means InProgress, 3 means Closing and 4 means Closed. It then creates two named rooms, sends a chat message with `userId: 0` (the value that addresses everyone) and opens the rooms.

```javascript
ZoomMtg.inMeetingServiceListener('onRoomStatusChange', (data) => {
  console.log('Breakout room status:', data);
});

ZoomMtg.createBreakoutRoom({
  rooms: [{ name: 'Room 1' }, { name: 'Room 2' }]
});
ZoomMtg.sendChat({ message: 'Hello!', userId: 0 });
ZoomMtg.openBreakoutRooms({});
```

A user enters a room with `joinBreakoutRoom({ roomId })` and exits with `leaveBreakoutRoom({})`. Someone can be relocated with `moveUserToBreakoutRoom`, which takes a `roomId`. To check state on demand, the app calls `getBreakoutRoomStatus({ success })`. When time is up, `closeBreakoutRooms({})` closes the rooms.

For the question period, `raiseHand` and `lowerHand` handle individual hands and `lowerAllHands({})` clears them all. A speaker's video can be spotlighted with `operateSpotlight` or pinned with `operatePin`; both accept `action: 'add'` or `action: 'remove'`. `allowMultiPin({ allow: true })` permits multi-pin. The skill's samples name the user key `userId` for `raiseHand` but `oderId` for `lowerHand`, `operateSpotlight`, `operatePin` and `moveUserToBreakoutRoom`.